An insurance company tells its contractor, Olumide, that the new claims-summary tool must reach Claude through Foundry. He has been drafting raw HTTP calls by hand, assuming that Anthropic's TypeScript code has nothing built for that platform.

He can drop the draft and use the Foundry SDK. The Anthropic TypeScript SDK repository (anthropic-sdk-typescript) added a Foundry SDK in version 0.70.0, released on 2025-11-18. It fits because it is Anthropic's own TypeScript SDK for the platform his client requires.

His assumption came from an earlier project that used version 0.68.0, dated 2025-10-28, three weeks before the Foundry SDK was added. For the claims tool, Olumide works from release 0.70.0 or later of the repository.